**The discovery phase of `build-mcp-server`**

The `build-mcp-server` skill in the `mcp-server-dev` plugin runs a short discovery phase before it writes any code for a Model Context Protocol (MCP) server. It asks about five things:

- What the server connects to: a cloud API, local process, filesystem or hardware.
- Who will use it: only the developer, a team, or anyone who installs it.
- Action surface size: a handful of operations or a large API wrapper.
- User interaction: plain text results, structured input via elicitation, or rich UI widgets.
- Upstream auth: API keys, OAuth 2.0, or none.

The agent skips ahead to its recommendation when the opening message already covers these.